Back from two weeks of leave, Henrik opened his terminal to pick up a half-finished firmware task. Claude Code wouldn't carry on, and he briefly considered reinstalling it. The text on screen was:

```
Your Claude session has expired. Sign in again to continue (claude auth login).
```

The message concerns his sign-in, not the installation. His Claude session has run out, and Claude Code needs him to authenticate once more before it continues. The command in parentheses is the one to run:

```bash
claude auth login
```

After signing in again with `claude auth login`, Henrik can go on working in Claude Code. The message itself carries the fix, so reading to the end of the line is enough to find it.